Three engineers share responsibility for a Claude agent that drafts maintenance tickets for an elevator-service company. The agent's configuration is described in a wiki page that one of them updates when he remembers, and a teammate returning from leave cannot tell which version is intended.

The fitting arrangement is to keep agents and environments as files in the repository and sync them using the Anthropic CLI, `ant`. These resources are relatively static, so they can sit beside the code in `agents/` and `environments/`, along with `claude-lock.json`. The sync command is:

```sh
ant apply
```

An engineer can run it by hand, or the team can run it from CI. To see what currently exists on the Claude API, anyone can inspect the resources from a terminal with `ant` subcommands such as `list` and `retrieve`. The wiki page gives way to the files in the repo.